**The plugin is installed, but nothing shows up**

A student working on a Java assignment installed the Claude Code plugin in IntelliJ IDEA from the JetBrains Marketplace. He expected code changes to open in the IDE's diff viewer, yet none of the Claude Code features appear.

Four checks cover this symptom in JetBrains IDEs:

1. Run Claude Code from the project root directory.
2. Confirm in the IDE settings that the JetBrains plugin is enabled.
3. Restart the IDE completely. One restart may not be enough, and it may take several.
4. With JetBrains Remote Development, make sure the plugin is installed on the remote host, through **Settings → Plugin (Host)**, and not on the local client machine.

His project is local, so the fourth check doesn't apply. He had started `claude` in a subfolder, so he begins with the first.